Guests at a boutique hotel ask the concierge bot what time the rooftop bar closes tonight, and the bot can't say. The developer hopes that letting Claude reason longer will produce the hours.

It won't. Thinking, the Claude feature for working through a problem before answering, adds no facts. Claude still has three things to draw on: the prompt, tool results and its training. Tonight's closing time is in none of them until the app puts it there, either in the prompt or through a tool's result.

Once the facts are present, thinking becomes useful for fitting them together. A Messages API request in Python to Claude Opus 5.6:

```python
import anthropic

client = anthropic.Anthropic()

response = client.messages.create(
    model="claude-opus-5-6",
    max_tokens=16000,
    thinking={"type": "adaptive"},
    messages=[{"role": "user", "content": "The bar closes at 11 pm and the spa at 8 pm. A guest arrives at 6 pm and wants dinner, spa and drinks. Suggest an order."}],
)
```